The operations director of an engineering consultancy has approval to roll out a managed AI app on employees' iPhones and iPads, and his staff sign in to work tools with Microsoft accounts. He wants to know the first concrete step and who he has to contact.

For Claude for Intune, the Claude app for organizations that manage iPhones and iPads with Microsoft Intune, the starting point is a request to Anthropic. The organization asks its account team or Claude support to enable Microsoft sign-in for its email domains. Employees will later sign in to the app with Microsoft and the company's SSO (single sign-on), after the IT team completes setup. The director should have his list of email domains ready when he makes the request.